tl;dv is an AI notetaker and meeting recorder that works with Google Meet, Zoom and Microsoft Teams. In the Claude marketplace it appears under the full title "tl;dv - AI Note Taker & Meeting Recorder: Transcripts, Summaries & Meeting Minutes". The listing carries the tagline "Meeting transcripts, notes & action items in Claude", and it invites users to ask Claude about any meeting that tl;dv has recorded.